**The plan file and compaction in Claude Code**

The plan file is the file Claude writes when planning in Claude Code's plan mode. It is useful in long sessions that change several packages, because such a session compacts its context as it goes, and conversation history may not survive compaction. After each compaction, Claude Code re-injects the plan file into context. The plan therefore remains available to Claude even where earlier conversation has been lost.